**Q: I got a `call refused` line for my Claude Code mod, so I assume my hook has a bug and needs rewriting. Where do I start?**

Read the rest of the line first, because the hook may need no change. `call refused` and `result withheld` both mean Claude Code couldn't copy a value to or from a hook that checks an action, such as `tool.call`. The extra text tells you what to do.

If the line includes `could not be given its argument`, your hook never ran. Leave it as it is.

If it includes `is not plain data: nesting deeper than 28000 levels`, the change is yours to make: reduce the nesting in the values your hook returns or passes on.